**Claude's tools stop starting on a Mac after an Xcode update**

Right after Xcode updates, some of Claude's tools in the old Claude Science desktop app on macOS may fail to start with an error that names the Xcode license. The block comes from macOS, which refuses to run the Python bundled with Apple's developer tools while the license remains unaccepted. Either open Xcode and agree using an administrator account, or accept from Terminal:

```bash
sudo xcodebuild -license accept
```

Once the license is accepted, tell Claude to retry the step that failed.